**Q: Each of our teams has its own workspace on Claude Platform on AWS. Is it fine to give every team's role the Safety Case IAM actions so they can handle their own cases?**

That would grant more than you intend. The Safety Case actions cover every workspace, so each team's role would reach cases well beyond its own. Limit who gets them.

For whichever IAM principal does call the beta Safety Cases API on Claude Platform on AWS, two sets of actions are required: the IAM actions for Safety Cases, and the two AWS STS actions that every caller needs. The principal authenticates with AWS credentials. The Compliance API also has to be turned on, since the Safety Cases API is part of it.